# Reference Card: Confirm These Before Building on Claude Managed Agents

**Status and header.** Claude Managed Agents is in beta. Its beta header is `managed-agents-2026-04-01`.

**Platforms.** The beta is offered on four platforms: the Claude API, Amazon Bedrock, Claude Platform on AWS, and Claude Models on Google Cloud (Anthropic managed).

**Models.** Twenty model IDs are supported:

| Family | Model IDs |
| --- | --- |
| Fable | `claude-fable-5-2`, `claude-fable-5-1`, `claude-fable-5` |
| Mythos | `claude-mythos-5-2`, `claude-mythos-5-1`, `claude-mythos-5`, `claude-mythos-preview` |
| Opus | `claude-opus-5-6`, `claude-opus-5-5`, `claude-opus-5`, `claude-opus-4-8`, `claude-opus-4-7`, `claude-opus-4-6`, `claude-opus-4-5-20251101` |
| Sonnet | `claude-sonnet-5-6`, `claude-sonnet-5-5`, `claude-sonnet-5`, `claude-sonnet-4-6` |
| Haiku | `claude-haiku-5-5`, `claude-haiku-4-5-20251001` |

**Retention.** Managed Agents is not eligible for zero data retention (ZDR). The one exception is self-hosted Managed Agents under Legacy ZDR. Sessions are stateful resources, so a session's history and transcript stay on Anthropic's servers, outside the sandbox where `bash` and the file tools run, until you delete that session.

**Limits on session history.** There are three: the workspace's API keys, the Developer and Admin roles in the Claude Console, and deletion of the session.

**Work that stays with you.** The security settings of a deployment leave four things uncovered:

1. The permissions of a key. Narrow those at the service that issued the key.
2. Custom tools that you write.
3. MCP servers that you run.
4. Infrastructure that you host yourself.